`build-report.mjs` and `build-report-lite.mjs` are the two eval report builders of the claude-api skill, both belonging in `shared/evals/report/`. Each reads the flow directory, `.claude/hillclimb/<flow>/` in the project, where a Claude app eval's results are stored, and each writes the same `trajectory/scores.tsv`. One of them produces the report, and which one runs depends on what is on disk. A hand-rolled HTML index is not used in their place.